# Request architecture and the Claude API prompt cache

The Claude API renders a request in a fixed order: `tools`, then `system`, then `messages`. A cache entry is keyed on the exact bytes up to a `cache_control` breakpoint, and a difference at any position invalidates whatever follows. The earlier a change sits, the more it destroys. For that reason three architectural decisions outweigh the placement of markers and should be settled before it.

**A frozen system prompt.** Text such as "current date: X", "mode: Y" or "user name: Z" looks harmless in `system`, but it lands near the front of the prefix, and each new value invalidates everything downstream. Dynamic context belongs later, inside `messages`. On models and platforms that support mid-conversation system messages it travels as `{"role": "system", ...}`; elsewhere, including Claude Sonnet 5, it travels as text in a user message. Position is what makes this cheap: a message added at turn 5 leaves turns 1 through 4 valid.

**Constant tools and a constant model.** Tool definitions occupy position 0. Adding one, dropping one, or only changing their order discards the entire cache, so the list should be serialized deterministically, sorted by name. Caches are also scoped to a model, which means that a model switch in the middle of a conversation loses them.

**Forks that match their parent.** A fork is a side computation sent as a separate API call, such as summarization, compaction or a sub-agent. It can read the parent conversation's cache only when its prefix is identical. Any difference in a rebuilt `system`, `tools` or `model` produces a complete miss. A fork therefore copies those three values verbatim and adds its own content at the end.